**Q: Our team isn't only doing sales copy. We post on social, support existing customers and write internal updates. Does the Brand Voice plugin have tone guidance for those too?**

All three appear in the Tone-by-Context Matrix of Brand Voice, the Tribe AI plugin for Claude Cowork, which rates each context on formality, energy and technical depth. Social media is Low-Medium formality, High energy and Low technical depth, with the principle "Brevity and personality". Customer success is Medium formality, Warm energy and Medium technical depth, with the principle "Empathy and competence". Internal comms are Low formality and Medium energy, their technical depth varies, and the principle is "Authentic, less polished".